**Q: `used_credits` in my TypeScript Agent SDK usage report looks about a hundred times too big. What unit is it in?**

A: Amounts in `rate_limits.extra_usage` are in minor units of `currency`, which means cents for USD, so divide by 100 to show dollars. This block of `SDKUsageReport`, the structured `/usage` report, is the usage-credits spend and cap for the billing period as the server reports them, and it is present when the plan has usage credits. Its fields are `is_enabled`, `monthly_limit`, `used_credits`, `utilization` and an optional `currency`. Check `is_enabled` too: it is `false` while usage credits can't pay for requests. `SDKUsageReport` is exported by Agent SDK v0.3.273 and later and is experimental, so its shape may change.